**Is there a one-liner for the system prompt? My order bot on `claude-opus-5-6` (Messages API) sometimes asks for `reserve_stock` and `ship_order` in a single turn, though shipping needs the reservation first.**

There is. Add this sentence to your system prompt:

```text
Only batch tool calls that are independent of each other.
```

Parallel tool use means one assistant turn can hold several `tool_use` blocks. The instruction reduces how often dependent calls appear together in such a batch. Expect fewer of these batches rather than none, so keep your handling code. When one does arrive, you can run it sequentially and stop at the first failure. Return a `tool_result` with `is_error: true` for any call you didn't run.